**Why a newly configured MCP server hasn't started yet**

A local MCP (Model Context Protocol) server that was just added to Claude Desktop doesn't start until the application loads the new configuration, and loading it takes a restart. The user must completely quit Claude Desktop and open it again. This step follows saving `claude_desktop_config.json`, the JSON file that tells Claude Desktop which servers to run and how to connect to them.